Four inputs are stated up front when an equity research initiation report presents its discounted cash flow valuation: the revenue CAGR for 2025-2029, the terminal growth rate, WACC (weighted average cost of capital) and the terminal-year EBITDA margin. Each is expressed as a percentage. They appear as the Key Assumptions of DCF Analysis in the report template that the initiating-coverage skill uses, within the equity-research plugin of Anthropic's anthropics/financial-services repository on GitHub.